**Q: My Claude Code cloud environment has Limited network access. I assume I need to allowlist my API's domain as well as add the network secret for it?**

Usually you don't. Cloud sessions can reach the hosts listed on a network secret (an API key that Anthropic's agent proxy adds to matching requests) even when the environment's network access level wouldn't otherwise allow them. Listing `api.example.com` on the secret makes that host reachable.

Two exceptions apply. Hosts that never get a secret don't gain access this way; that group covers GitHub, the Anthropic API, certain public package registries, some CDNs and Claude Code's telemetry export. And if your organization has the unified HIPAA configuration applied, an Owner has to allow the host first.